**Q: I use the beta plugin APIs in the Anthropic C# SDK. Which type and member names changed in 13.21.0, so I know what to fix?**

Release 13.21.0 (2026-12-14) renamed or moved several things for beta plugin callers. The error and details types for `plugin_name_taken`, `registration_pending`, `scan_failed`, `scan_pending`, `skill_name_taken` and `unsupported_charset` lost their Beta prefix and moved out of the beta namespace. Plugin types that had been nested under each use became shared named types.

Spelling changed too. Names for the gitlab marketplace source and the cli component type started following each language's spelling of GitLab and CLI. Names with the word sha did the same for SHA, which covers `commit_sha` and `last_sync_read_sha` on plugin marketplaces and `sha` on the beta Managed Agents commit checkout.